To learn how a Synapse file is annotated, or which custom metadata fields a Synapse dataset carries, a researcher can ask Claude directly. Asking about the annotations and metadata for file syn4553239 is one example, and asking for the custom fields of dataset syn66364675 is another. Claude answers such questions using the Synapse.org connector, within whatever access each project's controls allow.